A single Inference hook covers the inference requests behind users' conversations and sessions in every Claude product of a Claude Enterprise organization, sending them to its AI security server for an allow or deny verdict. Covered products include, but are not limited to, claude.ai, Cowork, Claude Code, Claude for Microsoft 365, Claude Tag and Claude in Chrome. The surface can be the web, the desktop or mobile apps, the CLI, or Slack. File checks, which are in beta, cover less than this.